`--plugin-dir <path>` is a `claude` flag in Claude Code that loads a plugin for the current session only, without installing it. The path may point to a plugin directory, a `.zip` archive, or a folder of plugins, in which case several are loaded. One flag accepts exactly one path, so additional paths each need their own flag:

```bash
claude --plugin-dir ./my-plugin --plugin-dir ./other.zip
```